A training coordinator is arranging a learning afternoon for six colleagues who want Claude to take on multi-step work with their files. Before she sends the invitation, she needs to know what each person must have ready so that nobody gets stuck partway through a lesson.

The Claude Academy course "Introduction to Claude Cowork" covers this topic. Cowork is Claude working directly with files, folders, and apps. The course has two product requirements. Each participant needs a paid Claude plan, which means Pro, Max, Team, or Enterprise. Each also needs the Claude desktop app for the lessons that work on folders on their own computer. The coordinator's invitation should therefore ask everyone to confirm that they are on one of those four plans and to install the Claude desktop app beforehand.